A hotel concierge bot begins each chat with tools for general questions. Once a guest gives a room number, Claude should be able to order room service, and after checkout that ability should disappear. The team's workaround in Go is to throw away the running loop and build a new one with a different tool list.

The Anthropic Go SDK's beta tool runner, which executes Claude's tool use loop automatically, can change its tools mid-run. Calling `AddTools(tool)` on the runner adds a tool, and `RemoveTools(tool)` drops one. Both come with a condition: `Betas` must include `anthropic.AnthropicBetaInlineTools2026_09_15`. For the concierge, the code sets that value in `Betas`, calls `runner.AddTools(roomServiceTool)` when the room number arrives, and calls `runner.RemoveTools(roomServiceTool)` at checkout, all on the same runner created by `client.Beta.Messages.NewToolRunner`.